**Q: We want to keep the claude-cookbooks research agent running on Modal well beyond a quick demo. How should we catch it when it goes down?**

Bring your own monitoring. For anything longer-lived than a demo, the Modal hosting guide in Anthropic's claude-cookbooks repository advises pointing your monitoring at the agent's `/health` endpoint and recreating the sandbox when that endpoint stops answering. The reason is that Modal does not probe `/health` itself: it keeps a sandbox alive until the `timeout=` passed to `Sandbox.create` expires, even if the server inside has died and requests are failing. `/health` is the one endpoint left open without the bearer token, and a working server answers `GET /health` with `200 {"status": "ok"}`.